**Equipping Claude champions**

*I've got my champions signed up for our Claude rollout. What do they need from me as admin?*

Champions, the power users who drive adoption within their departments, need five things from you:

- Permission to create Skills, which are instructions that tell Claude how to do a specific task. Consider also turning on peer-to-peer Skill sharing for the pilot group.
- A 30-minute orientation covering skills, plugins (packages of skills and connectors) and the governance model your organization is using.
- A shared space, such as a Slack channel or Teams group, where champions from different departments can trade what's working.
- Access to Anthropic's pre-built plugins, which serve as starting points.
- Recognition for what they contribute to the rollout.